`Thinking may not be enabled when tool_choice forces tool use.` is a 400 `invalid_request_error` from the Claude API. It appears when a request enables extended thinking, the fixed budget set with `budget_tokens`, and also sets `tool_choice` to `any` or to a named tool. Both of those choices force tool use. Changing `tool_choice` to `auto` or `none` clears the error.